**Operator runbook: an `ant` CLI session for attaching an EFS bucket**

Use this runbook when you run Admin API requests from the `ant` CLI to set up customer-owned storage on Google Cloud Storage. Customer-owned storage is the Enterprise Frontier Safeguards (EFS) option that holds a workspace's Sealed Safety Data in your own bucket. EFS is in beta.

**At the start of the session**

Leave exactly one credential in the shell, the `org:admin` access token. A leftover API key takes priority in the CLI, so remove it:

```bash
unset ANTHROPIC_API_KEY
export ANTHROPIC_AUTH_TOKEN="<org:admin access token>"
```

**Before each command**

Check whether the command is a workspace request that sets `inference_data_privacy`. Attach and detach requests are. The CLI leaves the EFS beta header off those requests, so add this flag to the command yourself:

```bash
--beta efs-2026-10-01
```

Commands that act on an External Storage, Anthropic's record of your bucket, don't need the flag, since the CLI already sends that header for them.

**When a command is refused**

| What you see | What to do |
|---|---|
| A 401 error | Obtain a new access token and export it again. These tokens are short-lived. |
| Any other refusal | Read the printed output. The CLI shows the entire response body, and the field to find is `error.details.error_code`. |

**After opening a new terminal**

Repeat the two environment commands. If your shell profile sets `ANTHROPIC_API_KEY`, a fresh terminal has it again, and `ant` sends that key in place of the token once both variables hold values.